`application/pdf` is the `media_type` that accompanies a `base64` source when a local PDF is sent inline for Claude API citations. The `data` field holds the encoded file. In Python, the file's bytes are read, base64-encoded and decoded to a string:

```python
pdf_base64 = base64.standard_b64encode(
    pathlib.Path("/path/to/document.pdf").read_bytes()
).decode()

document_block = {
    "type": "document",
    "source": {
        "type": "base64",
        "media_type": "application/pdf",
        "data": pdf_base64,
    },
    "citations": {"enabled": True},
}
```

A scanned PDF with no extractable text can't be cited.